**Q: I set `allowed_tools=["Read", "Glob", "Grep"]` in the Python Claude Agent SDK to make my agent read-only. That removes every other tool, right?**

It doesn't. The option `allowed_tools` (Python), or `allowedTools` (TypeScript), decides which tool calls are pre-approved. Tools that you leave off the list stay available to the agent, so the list does not define the agent's full toolset.

```python
options = ClaudeAgentOptions(
    model="claude-sonnet-5",
    allowed_tools=["Read", "Glob", "Grep"],
)
```

With these options, calls to Read, Glob and Grep are approved in advance, and the other tools still exist in the session. Two related options also deal with approval: `permission_mode` controls what the agent can do without approval, and `can_use_tool` takes your own approval callback for tool calls.